A developer who wants to code with Claude from the terminal and also use Claude for other tasks can cover both with a single subscription. The tool for terminal-based coding workflows is Claude Code, and access to it is a listed benefit of the Claude Max plan for individuals. No second subscription is needed for it, because Max bundles it into one unified plan.